Dmitri writes request validators for an engineering team. A colleague hands him a small JSON object with a type string about tool uses and a count, and asks whether zero or a negative count is allowed by the Claude beta Messages API.

The object matches `BetaToolUsesKeep`, which has two fields. Its `type` is the fixed string `"tool_uses"`, and its `value` is a number with a minimum of 0. A valid instance looks like this:

```json
{
  "type": "tool_uses",
  "value": 3
}
```

Because the minimum is 0, a `value` of 0 fits the schema and -1 does not. Dmitri's validator makes two checks for `BetaToolUsesKeep`: that `type` equals `"tool_uses"` exactly, and that `value` is a number no lower than 0.